# How to delete External Storage in the Claude API

External Storage is a beta feature of the Claude API for registering a bucket in your organization's own cloud account. These steps remove one registration and handle the two refusals specific to deletion.

**1. Send the delete.**

```
DELETE /v1/organizations/external_storage/{external_storage_id}
```

Storage that is pending configuration, available, or active but never attached is deleted at once, unless an Enterprise Frontier Safeguards workspace policy lists it.

**2. If you get HTTP 400, read `error_code`.**

- `external_storage_in_workspace_policy` means an Enterprise Frontier Safeguards workspace policy lists this storage as allowed storage. Deletion is blocked for as long as that listing stands.
- `external_storage_in_use` means the storage is `active` or `draining`, and your request did not erase it. The error message tells you the next step.

**3. For `draining` storage, check what your request set in motion.** The 400 does not prove that nothing happened, because the delete may have begun a removal that can't be undone. Fetch the storage:

```
GET /v1/organizations/external_storage/{external_storage_id}
```

Look at `status.removal_started`. When it is true, send the delete again later to finish.

**4. Finish the job if you need room on a Workspace.** Each Workspace may have 100 different External Storage resources attached over its lifetime, and at that ceiling the API returns HTTP 400 `storage_attach_limit_reached`. Detaching a resource does not lower the count. A detached resource keeps counting until it is deleted, so a delete that was refused leaves the tally where it was.